**Can the session tool runner be my entire client for a Claude Managed Agents session in Go? I'd like to delete the streaming code.**

Keep the streaming code. The runner from `client.Beta.Sessions.Events.NewToolRunner` covers custom tool calls: it runs the allowed ones, sends their results and reconnects. Two jobs fall outside it.

The first is confirmations. A tool call paused for your decision, marked by an `EvaluatedPermission` of `anthropic.BetaManagedAgentsAgentEvaluatedPermissionAsk`, needs an allow or deny from you, and the runner never sends one. The second is output, because the runner doesn't show you what the agent says.

Both belong to an event loop that you write on top of `client.Beta.Sessions.Events.StreamEvents`, running beside the runner. Also make sure you are on the latest Go SDK, as an older runner can run a denied call.